**Q: Am I remembering correctly that Anthropic suggests timing patching up to a verified production fix, not to a closed ticket? And what's the metric for code review?**

You remember it correctly. In "Seven security projects for defenders to start now," published December 18, 2026, Anthropic's Michael Moore suggests tracking patching by the median time from disclosure to a verified fix in production. He writes that "A closed ticket is not evidence that the vulnerability is gone." For security review, his metric is the share of repositories with a required agent review and a current threat model. The required agent review is an AI agent's mandatory security review on every pull request, and the threat model is kept in the repository and updated alongside changes that affect it.